Visitors to a PHP aquarium-supplies shop type questions into a help box. The code makes a blank message object, attaches the question, and marks it as coming from the customer. Following an upgrade, the attach step fails because PHP says the method is undefined.

Claude's PHP SDK for API version `2026-10-21` has one class per role in `Anthropic\Messages`: `UserMessageParam`, `AssistantMessageParam`, and `SystemMessageParam`. Each sets `role` itself. Both `(new MessageParam())->withContent()` and `MessageParam::fromArray()` now throw "Call to undefined method", since those methods belong on the role classes. The shop calls them on `UserMessageParam`:

```php
(new UserMessageParam())->withContent('Hello, Claude');
```

A single call is shorter still, and it needs no `role` argument:

```php
UserMessageParam::with('Hello, Claude');
```

Code that rebuilds customer turns from arrays uses `UserMessageParam::fromArray()` in the same way.